Sending a message, making a payment, signing a document, and deleting something are four actions that one Anthropic product is designed to ask about before it proceeds. The same product takes requests as typed text or recorded voice messages, as a person would, does the work inside your connected apps, and tells you when you are needed. Its name is Claude Duet, and it is a version of Claude currently offered as a waitlisted research preview to Pro, Max, and Ultra users in five countries: Brazil, India, Indonesia, Japan, and the US.